**Which advisor models give readable advice? I figured all the Opus ones did.**

Only five models do, and the split doesn't follow model family. When used as the advisor in the Claude Messages API advisor tool (beta, header `advisor-tool-2026-03-01`), these return plaintext in an `advisor_result`: Claude Opus 4.8, Claude Opus 4.7, Claude Opus 4.6, Claude Sonnet 5 and Claude Sonnet 4.6.

Every other advisor model returns an `advisor_redacted_result`, with the advice encrypted in `encrypted_content`. That group includes `claude-opus-5-6`, so an Opus advisor is no guarantee of readable output. The advisor is the model named in the tool's `model` parameter, which the model running your request consults for guidance. That parameter is what determines the variant you receive.